What a chosen candidate is being offered gets set down in writing as five fixed items, namely role, start date, pay, classification and reporting line, plus whatever conditions apply, such as a background check, verification of a license or a period of probation. That list defines the contents of an offer letter in the onboarding reference of hiring-screener, one of the skills in the Small Business plugin published by Anthropic.